Priyanka inherits a Rust chatbot that a former colleague wrote against a 0.0.x release of the `anthropic` crate. She bumps the dependency to 0.1.0, and the code no longer compiles. She suspects a bad release.

The explanation is a change of ownership. Versions 0.0.9 and below of the crate were a community-built SDK written by Abdelhamid Bakhta (@AbdelStark), who passed the crate name on to Anthropic. From version 0.1.0, the name belongs to the Anthropic SDK for Rust, which Anthropic develops and maintains, and its API differs from that of 0.0.x. Priyanka can port her calls to the new API, which is in public beta and may still see breaking changes. Alternatively, she can stay on the archived community SDK by depending on `anthropic = "0.0.9"`.